When setting two Opus generations next to each other on Anthropic's SWE-bench Pro coding subset, the per-turn token cap is one condition that stayed fixed: 16,384 tokens for the September 2026 Claude Opus 5.5 runs and for the earlier model's runs alike. Those earlier runs were three in number and took place on a single day, August 4, 2026. Two were at default effort and are averaged, and one was at `low`. Together they supply Anthropic's Claude Opus 5 figures for this benchmark.